**Q: My service calls a few different Claude models, old and new. Which prompt-only way of getting JSON won't fall over depending on the model?**

Go with tags and stop sequences, which work on every Claude model. With tags, you instruct Claude to place each piece of JSON inside XML tags that you name, then collect the contents afterward. A stop sequence gets rid of text that would otherwise follow the JSON. Assistant-message prefill, where the request finishes with a partial assistant message, is the technique that isn't portable. Claude Haiku 4.5, a legacy model, is alone in accepting it; Claude Opus 5.5, Claude Sonnet 5.5, Claude Fable 5.1 and Claude Haiku 5.5 all respond with a 400.